Approval of a browser action in the Anthropic TypeScript SDK requires the exact value `true`. Anything else blocks the call, as does a thrown exception, and throwing `ToolError` lets you phrase the refusal. Since the question precedes every call, members you don't want to gate need an early approval, with `ctx` typed as `BetaConfirmContext`:

```ts
if (!['javascript_exec', 'file_upload'].includes(ctx.member)) return true;
```

The callback is the `confirm` option, of type `(ctx) => boolean`, on the beta browser toolset `browser_toolset_20260801`. A toolset built without it asks no one.